Self-hosted environments in Claude Tag honor domain entries on one condition: their sessions must send requests through an Agent Proxy. Domain entries, the allow and block rules in a Bundle, act only on traffic passing through that proxy, so without it they do nothing in an environment you host. You can operate the proxy yourself as a self-hosted Agent Proxy. The Claude Tag API used to manage the entries is in beta and open only to Claude Enterprise organizations.